**`text` blocks in a response that calls `wait`**

A `text` block is how Claude's written words normally appear in a Claude Messages API response. With async tools, where a slow call gets a `running` result first and its outcome later, there is a caveat. What Claude writes ahead of calling the `wait` tool isn't always delivered to your application in that form. The response still has a `stop_reason` of `tool_use` and the `tool_use` block for `wait`, so write your handler to work whether or not a `text` block comes with it.